An architecture practice on Claude Enterprise wants a gallery of its best Cowork briefs for new hires. Staff currently paste screenshots from claude.ai on the web and their phones into a shared folder.

The Compliance API can fetch the transcripts instead. On August 3, 2026, it began returning Cowork sessions started on claude.ai web or mobile, in beta for Claude Enterprise organizations, through two endpoints:

```
GET /v1/compliance/apps/sessions/remote
GET /v1/compliance/apps/sessions/remote/{session_id}/messages
```

The first lists these cloud sessions, and the second returns one session's transcript. Both worked with the organization's existing Compliance Access Key carrying the `read:compliance_user_data` scope. The developer lists sessions, lets a partner pick the good ones, and pulls each transcript by ID. On August 26, 2026, the session endpoints left beta for Cowork and Claude Code sessions.